**Filler Compared with Plain Speech in the Slop Test**

Among the rules in the Slop Test, the draft-checking file of the outreach-composer skill in Anthropic's small-business plugin, is a list of banned filler: phrases that take up space without carrying meaning. The table sets each group beside the file's objection or replacement.

| Phrase to cut | The file's objection or replacement |
|---|---|
| "reach out," "circle back," "touch base" | A corporate register that almost no owner actually uses |
| "leverage," "utilize," "solutions" | Nobody says these out loud |
| "synergy," "align," "unlock" | Instantly recognizable as generated |
| "excited to" | Manufactured enthusiasm reads as fake |
| "at your earliest convenience" | Write "when you get a chance" |
| "I'd love to" | It usually means "I want to," so write that |
| "just following up," "just bumping this" | They say the follow-up has no content |
| "let me know if you have any questions" | A filler closer; a real ask belongs there |

Several objections rest on the difference between written jargon and what a business owner says in conversation. The same standard drives the first of the test's fast checks, where Claude reads a sentence aloud in the owner's voice and rewrites it if it sounds like a brochure. The file regards business email that nobody would ever say as "the most common tell there is."

The filler table is one list written into the file. The fourth fast check is about one owner in particular: it asks whether the draft contains a phrase this owner has never used, and it sends Claude to the never-uses list in the shared voice profile to find out. The stated reason is that a single foreign phrase undoes an otherwise good message.